**Q: Smallest cacheable prompt on Claude Fable 5.2?**

512 tokens. That is half of the 1,024-token minimum for prompt caching on Claude Opus 4.8. The difference matters for prompts between those two lengths: a 600-token or 900-token prompt was too short to cache on Claude Opus 4.8, but it can create a cache entry on Claude Fable 5.2 with no code change on your side. When you migrate from `claude-opus-4-8` to `claude-fable-5-2`, review the prompts that sit near the minimum so you know which ones can begin creating entries. Prompts under 512 tokens remain below the minimum on Claude Fable 5.2.